**Q: How do you test a long guided workflow like Jamf's self-evaluation skill without sitting through the whole thing?**

Jamf software engineer Nick Benyo did it with an instruction. The Claude Cowork skill walks engineers through a performance self-evaluation, competency by competency, and a typical session runs 60 to 90 minutes. To test it, Benyo told the skill to sample a few questions from each competency instead of running the full set. He told Anthropic that it adjusted on the fly, with no code change and no redeployment. "The test framework was up and running in a single prompt," he said.